**Delete a Memory and memory versions (Amazon Bedrock)**

Delete a Memory, a beta endpoint of the Claude API on Amazon Bedrock, removes a memory from its memory store but doesn't delete that memory's versions. List Memory Versions continues to return them while they are retained. Each version is kept for at least the version retention period, counted from when the version was written. The exception is deletion of the memory store itself, in which case that minimum retention does not hold.